`ant auth login --scope org:admin` is one of two ways to obtain the OAuth access token that the Claude API's Get Service Account endpoint requires:

```bash
ant auth login --scope org:admin
```

The other way is a workload identity federation (WIF) rule. Either route supplies a token with the `org:admin` scope, which `GET /v1/organizations/service_accounts/{service_account_id}` needs in order to return a service account. An Admin API key is not an alternative, since this endpoint does not accept one.